One helper takes items off the queue and a second one runs them when a webhook wakes a self-hosted Claude Managed Agents worker. The item handler, `handle_item` in Python or `handleItem` in TypeScript, services an already-claimed item and does no polling. It belongs to the worker returned by `worker(workdir="/workspace")`, or `worker({workdir})` in TypeScript. The claimed items come from `poller(...)`, which yields them until the drain ends. Both `poller` and `worker` are found in the Python and TypeScript SDKs under `client.beta.environments.work`.